# Self-test: diagnose five Claude Fable 5.1 requests

Read each case, decide on a fix, then compare with the answer.

**1.** A grading script asks Claude Fable 5.1, "Does this program compile without errors?" and some submissions return `stop_reason: "refusal"`.

*Answer:* That value means the safety classifiers blocked the request, and compile-check phrasing makes false positives more likely. Ask "Are there any bugs in this program?" instead.

**2.** The same script runs cleanly on a popular language but is blocked more often on an obscure one.

*Answer:* Lesser-known languages are a known trigger on Claude Fable 5.1. Tell the model what the language is and how it works, for example by letting it consult the language's documentation.

**3.** An agent is refused shortly after a tool returns an archive encoded as base64.

*Answer:* Base64-encoded tool output in the context can set off a false positive. Removing tools that return it is the recommended fix.

**4.** A request at `max` effort for a complete code file takes far longer than expected, though the reply has an ordinary length.

*Answer:* At `xhigh` and especially `max`, Claude Fable 5.1 can think longer before replying, and it might draft much of a long deliverable in thinking before writing it again as the reply. That adds waiting time and output tokens. Try `high` first, and return to a higher level only after measuring a quality gain.

**5.** A team has measured that gain at `xhigh` and sets `max_tokens` to the length of the document it expects. The output stops partway.

*Answer:* Thinking and reply draw on one limit, and reaching it cuts the response off. Set `max_tokens` high enough to cover both the thinking and the reply.